To keep exporting when a Compliance API listing of local sessions fails with "The local-sessions index cannot currently evaluate retention overrides for this page. Try again later.", you have two options. You can come back later and begin again with no `page` parameter. Or you can request a smaller time range, shrinking it until the call goes through, and export the omitted range by itself on a later run. The time range to narrow is the `created_at` window.